**The `"thinking.type.between_tools" is not supported` error**

A 400 `invalid_request_error` starting with the text below means `thinking: {"type": "between_tools"}` went to a model other than Claude Sonnet 5.5, the only one in the Claude API that accepts it.

```text
"thinking.type.between_tools" is not supported for this model.
```

Remove the `thinking` field (`Thinking` in the C# and Go SDKs) or replace the type with one the model accepts. Where the model has thinking always on, `output_config.effort` set to `low` minimizes thinking.